**Briefing: responsibility and records in "The AI investment firm"**

This briefing covers what Anthropic's guide "The AI investment firm" says about who is accountable for Claude's work and what records that work leaves.

**Responsibility.** The guide states that Claude doesn't provide investment, legal, tax or compliance advice. Decisions and regulatory obligations remain the responsibility of each firm. Before a piece of work goes to a client, gets filed or is acted on, a person reviews it and approves it.

**The archive.** Under the heading "Everything is recorded," the guide says that prompts and responses go to the firm's compliance archive. It gives two routes. One is the firm's own cloud logging. The other is Anthropic's Compliance API, which is available on Enterprise plans.

**Agent and coding records.** The record goes beyond prompts and responses, since agents also log the reasoning behind what they produce. Claude Code, Anthropic's coding tool, runs with per-user attribution, so activity is tied to an individual user, and it runs with sandboxing.

**Separation between pods.** Multi-manager firms organize their investment teams as pods. At these firms, the guide says, skills and memory are kept separate for each pod. A skill, in the guide's usage, is a written account of how a task is done, set down by the people who do that work best.